At least twelve months must pass after the release of Model Context Protocol (MCP) revision `2026-07-28` before Dynamic Client Registration becomes eligible for removal from the specification. That revision deprecated the mechanism, which gives MCP clients OAuth client IDs with no user interaction, and pointed new implementations to Client ID Metadata Documents. The twelve months are a minimum period during which the feature stays specified, and the rule that provides this period is MCP's feature lifecycle policy.